A language-practice app calls the Claude API directly and lets subscribers pick a model for their ongoing conversation partner. Chats run for months, so every model in the picker must be able to condense old turns automatically.

Threshold compaction handles that by summarizing older context once input tokens reach a trigger. Through the Messages API on the Claude API it is in beta, enabled with a `compact_20260112` edit and the `compact-2026-01-12` header, and it supports these models:

- Claude Fable 5.2, 5.1 and 5
- Claude Mythos 5.2, 5.1, 5 and Claude Mythos Preview
- Claude Opus 5.6, 5.5, 5, 4.8, 4.7 and 4.6
- Claude Sonnet 5.6, 5.5, 5 and 4.6
- Claude Haiku 5.5

The picker can be filled from this list. Claude Haiku 5.5 is its only Haiku model; Claude Haiku 4.5 isn't listed for the Messages API. Other platforms have their own lists.